**`PreToolUse` decision order**

`PreToolUse` is the Claude Code hook event that fires before a tool call executes. Several hooks can match the same call, and each may return a permission decision. Claude Code resolves the conflict by applying the most restrictive decision, ranked in this order: `deny`, `defer`, `ask`, `allow`. A `deny` beats every other answer, `defer` beats `ask` and `allow`, and `ask` beats `allow`. An `allow` wins only when no other hook returned a stricter decision.